**Putting a User into an RBAC Group in Claude Enterprise**

Placing a User in an RBAC Group through the Claude organization API calls for a POST request to the group's `members` path. If the group has source type `"scim"`, an identity provider provisioned it, and the API cannot change who belongs to it. The operation for adding the User is Add RBAC Group Member:

```
POST /v1/organizations/rbac_groups/{rbac_group_id}/members
```